**Getting the Databricks CLI authenticated from Claude**

Authenticating the Databricks CLI involves a profile of one of three kinds: OAuth, PAT (personal access token), or service principal, at either the workspace or the account level. The Databricks plugin for Claude wraps this in a sequence that begins with an install check, moves on to making that profile, and ends with verification. That sequence is started with the plugin's `/setup` command.